**Building an allowlist: which IDs beyond the 4-series support structured outputs?**

*Our gateway should enable schema-constrained replies only for models that handle them. Exact strings, please.*

Apart from the Claude 4-series models, fourteen model IDs support Claude's structured outputs:

- **Fable:** `claude-fable-5-2`, `claude-fable-5-1`, `claude-fable-5`
- **Mythos:** `claude-mythos-5-2`, `claude-mythos-5-1`, `claude-mythos-5`, `claude-mythos-preview`
- **Opus:** `claude-opus-5-6`, `claude-opus-5-5`, `claude-opus-5`
- **Sonnet:** `claude-sonnet-5-6`, `claude-sonnet-5-5`, `claude-sonnet-5`
- **Haiku:** `claude-haiku-5-5`

An allowlist tells you where the feature is available, but a schema may not be treated identically by all of them. Claude 5.5 and earlier models differ in some rules and limits.